Ultra, the Claude plan formerly called Max 20x, is priced at $200 a month on the web, according to Anthropic's changelog entry of October 30, 2026. Its usage allowance is expressed relative to Claude's Pro plan: Ultra includes 10 times Pro's usage every week. Anthropic adds the caveat that additional usage limits may apply.